The Reviewer in Claude Science has Claude check its own work after it has run code. You run it from the chat's activity panel, or you can turn on auto-review, which draws down your usage faster. For an explanation of how a number or figure was made, you can simply ask Claude. Claude can make mistakes, so check any result yourself before you rely on it.